`store.event_poll_interval` (`CMA_STORE__EVENT_POLL_INTERVAL`) is how often each self-hosted Claude Managed Agents server asks the database for the latest events in the sessions that its clients are streaming. The default is `25ms`. An event that another server recorded waits at most about this long before it reaches the stream. The setting applies only with `store.backend: postgres`.

```yaml
store:
  event_poll_interval: 25ms
```